**"Run" and "See" in Skill instructions**

"Run" and "See" are the opening words of two example instructions that make execution intent clear in an Agent Skill:

- "Run `analyze_form.py` to extract fields" tells Claude to execute the script.
- "See `analyze_form.py` for the extraction algorithm" tells Claude to read the script as reference.

Both lines point at the same file, and only the wording decides how Claude should use it. Running is the most common case, while reading as reference is meant for complex logic.